**Q: We cache heavily and run Claude Sonnet 5.5 for bug fixing. I've ruled out Claude Opus 5.5 as 2x the spend. Fair?**

The 2x is accurate per token: every Claude Opus 5.5 token price, including cache reads, is double the Claude Sonnet 5.5 price. Per solved task, the gap can almost disappear. Anthropic's SWE-bench Pro subset gave these results:

| Model | Effort | Solved | Cost per solved task |
| --- | --- | --- | --- |
| Claude Sonnet 5.5 | `high` (default) | 87.6% | $0.11 USD |
| Claude Opus 5.5 | `low` | 87.4% | $0.12 USD |

Opus 5.5 at `low` cost about 7% more per solved task, and the difference in solve rate fell inside run-to-run noise. Keep it on your shortlist and price both models on your own bugs.